A DevOps engineer at a game studio set up hands-free connector access and got neither a yes nor a no. She needs to decide whether the trouble lies with the vendor's server or elsewhere.

Claude's Compliance API narrows it down. `GET /v1/compliance/activities` returns `mcp_server_managed_auth_issuer_registered` when an administrator asks an MCP server's authorization server to trust an identity issuer for enterprise managed authorization (auto-connect). When `outcome` is "unconfirmed", `result_code` gives the cause:

- "authorization_server_unavailable": the server couldn't be reached, didn't answer in time, answered with a server error, or sent an answer too long to read.
- "authorization_server_redirected": it answered with a redirect, which is not followed.
- "authorization_server_invalid_response": its answer couldn't be understood.
- "internal_error": an error occurred at Anthropic, so it isn't known whether the request was sent.

In all four cases the issuer may or may not be trusted.